**Troubleshooting: "Our observability platform isn't a Claude partner"**

*Symptom.* A team wants OpenTelemetry traces from the Claude API or the Anthropic SDK. Someone scans Anthropic's partner names, doesn't find the team's current tool, and concludes that a migration is required.

*Cause.* The partner list has been read as an allowlist, which it is not. Claude traces can go to any platform that accepts OTLP, the OpenTelemetry Protocol, and the named partners are simply included among those platforms.

*Check 1: look again for the tool.* Many general observability products are partners that can receive Claude traces:

- Datadog, which offers AI-powered observability and security
- Dynatrace, observability built for the age of AI
- New Relic, an intelligent observability platform
- Elastic, whose observability is built on open source
- Grafana Cloud, a fully managed open observability platform
- Honeycomb, an observability platform for the new shape of software

*Check 2: confirm OTLP support.* When the tool really isn't named, find out whether it accepts OTLP. If it does, it is a valid destination and the team can stay on it.

*Check 3: consider how spans will appear.* A span is one step in a trace, such as a model request or a tool use. The Claude API and the SDK label spans with attributes from the GenAI semantic conventions, so a platform that supports those conventions recognizes the spans without extra setup.

*Resolution.* Set up SDK tracing, API tracing, or both, and point the traces at the existing OTLP-capable platform.